Pre-release Claude Fable 5.2 gained measurably only at its top effort level in Anthropic's November 3, 2026, DeepResearch Bench II runs, which grade research answers against expert-derived rubrics. Across the 44 tasks that every setting answered and the judge fully graded, it scored 54.5% at `low` for $1.50 USD per task, 55.0% at `medium` for $2.20 USD, and 57.7% at `high` for $4.86 USD. `high` beat `low` by 3.3 points (95% interval 1.7 to 4.9) at about 3.2 times the cost. The 0.6-point edge of `medium` over `low` had an interval of -0.6 to 1.8.